**`AGENTS.md` in Claude Code**

`AGENTS.md` is read by Claude in Claude Code when a repository already contains it, but only until a `CLAUDE.md` (project instructions) or `CLAUDE.local.md` (personal preferences) is added. Creating either of those files ends the automatic reading of `AGENTS.md`. To have Claude read both the existing file and the new one, import `AGENTS.md` into whichever file you add.